**We pull `GET /v1/compliance/activities` into our logs. When someone disconnects an OAuth app, which event should I look for, and will I always see one?**

Look for `platform_oauth_connection_revoked` in the Claude API compliance activity feed. An OAuth connection is the consent given to an OAuth app, and this activity means that consent was revoked, so the app can't obtain new tokens through it anymore. The record holds `oauth_client_id`, `oauth_connection_id` (the tagged ID of the revoked connection) and, optionally, a `reason`.

You won't always see one, because some revocations go unrecorded. When the app itself revokes the connection, or the organization that registered the app does, the event appears only in that registering organization, and it may not be recorded there either.